**Where a slow tool's answer ends up**

A real estate site has an agent on Claude Managed Agents that requests property valuations from a tool that takes minutes. The developer has set things up so buyers can keep asking questions, and wants to understand who receives the valuation when it is finally ready.

The session uses async tools, a beta feature on select models enabled with `async_tools` set to `{"type": "enabled"}` at creation. In that mode the agent writes a short script, which Anthropic's servers run, and the script calls the valuation tool. The script does the waiting, which is why the conversation can continue.

When the valuation is done, the tool's result goes to the script that made the call. The agent then reads the script's output and answers the app. The path has two steps: tool to script, and script output to agent.